`server.registerTool` adds a tool to a server in v1 of the MCP (Model Context Protocol) TypeScript SDK. It takes three arguments: the tool's name, a config object and a handler. The config holds fields such as `title`, `description`, `inputSchema` and `outputSchema`, and the handler is an async function that receives the input parameters. This pattern comes from Anthropic's mcp-builder Node/TypeScript guide, which is meant for projects already on v1.

```typescript
server.registerTool(
  "tool_name",
  {
    title: "Tool Display Name",
    description: "What the tool does",
    inputSchema: { param: z.string() },
    outputSchema: { result: z.string() }
  },
  async ({ param }) => {
    const output = { result: `Processed: ${param}` };
    return {
      content: [{ type: "text", text: JSON.stringify(output) }],
      structuredContent: output // Modern pattern for structured data
    };
  }
);
```